Omar has been moved to a new product line and knows little about the sector that it serves. He has a week to learn how the field is divided and what analysts and experts say about it. He asks a colleague whether anything that plugs into Claude covers whole sectors as well as individual firms.

His colleague points him to the Speeda connector in Claude's marketplace, which has six tools for industry research, reports and insights. Three are named for industries: `get_industry`, `get_industry_report` and `get_industry_segments`. Two are named for insights: `fetch_insights` and `fetch_single_insight`. The sixth is `fetch_single_report`. The listing says that Speeda gives access to analyst-written industry and trend reports and to expert insights, which is the reading that Omar needs. He can add the connector by selecting "Add to Claude" at claude.com/marketplace/plugins/speeda.